**One support ticket, three graders, three kinds of `expected`**

Consider a single input to a Claude support app: "My order arrived with a cracked lid." Depending on what the eval asks about this ticket, the case's `expected` field holds something quite different. Most eval cases carry that field next to the input, yet it is not always a ground-truth answer. The grader is picked first and the field's contents follow.

**Programmatic check.** If the app assigns a category from a fixed set, code can compare the output with a target. Here `expected` is that literal value, perhaps the label `damaged_item`.

**Pairwise comparison.** If the team is comparing a new prompt with the old one, a judge model reads two candidate replies and picks the better. Now `expected` is the baseline reply, which serves as the point of comparison and makes no claim to being correct.

**Pointwise rubric.** If there is no baseline and each drafted reply needs its own score, a judge model reads one output against a rubric. In that setup `expected` might be rubric text written for this ticket alone, such as "acknowledges the cracked lid and states a next step".

Whichever grader is chosen, the `/claude-api build-eval` workflow tries it on a few pilot cases before a full run. Their results go under the flow's directory, where `<flow>` names the flow being evaluated and `<id>` identifies a case:

```
.claude/hillclimb/<flow>/baseline/
  results.jsonl
  traces/<id>_rep0.json
```

Every pilot case contributes a row to `results.jsonl` and has one trace file, matching the shape that the full runner writes later. The report builder is then run on the flow directory, which produces the `report.html` that the app's owner opens.